Subagents in Claude Code let Claude delegate independent work away from the main conversation. They are good for parallel work, for keeping noisy output out of your way, and for independent review, though each of those uses costs extra tokens. Protecting the context window is rarely a reason to use them anymore, since running out of context is seldom the problem. Handing the same task to a subagent does not make the answer better. A fresh reviewer does help, because it hasn't seen your reasoning, and that differs from delegating.